For an afternoon experiment, Theo wants Claude to sort his used-bookstore inventory notes into genres. The script will only ever run on his own Mac, and he would prefer not to paste a secret into it.

CLI sign-in is the Claude API authentication method for work on your own computer, and it takes two steps. Theo first installs the `ant` command-line tool, then signs in:

```bash
curl -fsSL https://platform.claude.com/install/ant.sh | sh
ant auth login
```

The second command opens his browser. Once he finishes there, the CLI keeps a short-lived access token on that Mac. The token covers the single workspace he selected, and requests made with it act as Theo himself. The Claude SDKs and the CLI pick up the token without further setup.